**Reviewing a teammate's Claude Admin API cleanup script: it loops over departed users, removes them, and swallows exceptions. Nitpick or real problem?**

It's a real problem. When a request that removes access fails, the access stays exactly where it was, so each removal needs its success confirmed. In Python, a call like this should have its outcome checked:

```python
import anthropic

client = anthropic.Anthropic()

removed_user = client.organization.users.remove("user_01WxYzAbCdEfGhJkMnPqRsTu")
print(f"id: {removed_user.id}")
```

In a Claude Console organization, run member removals with an `org:admin` access token in `ANTHROPIC_AUTH_TOKEN` and `ANTHROPIC_API_KEY` unset. While extending the script, add the other recommended upkeep: regular audits of member roles and permissions, deleting pending invites you no longer need, and archiving workspaces nobody uses.